Blocking an action from a Claude Code hook script involves printing an explanation to stderr and then exiting with code 2. The explanation's audience varies by event. On some events it goes to Claude as feedback, on others it is shown to the user, and on `ConfigChange` and `Elicitation` nothing is displayed. Not every event allows blocking: a `SessionStart` hook, among others, only gets its stderr shown to the user while Claude Code carries on, even with exit code 2.